Amara is writing a chatbot for a hiking-gear shop. She already has a function that looks up conditions for a city, and she has been describing its arguments to Claude in a paragraph of prose and then picking values out of the reply by hand.

The `tools` array of a Claude Messages API request (`POST /v1/messages`) lets her define that function in a structured way. A tool can be defined with a `name` and an `input_schema` of `"type": "object"`. The schema holds `properties`, each with a `type` and `description`, and a `required` list. The schema here is the API reference's example, with a tool name of her own:

```json
"tools": [{
  "name": "get_weather",
  "input_schema": {
    "type": "object",
    "properties": {
      "location": {
        "description": "The city and state, e.g. San Francisco, CA",
        "type": "string"
      },
      "unit": {
        "description": "Unit for the output - one of (celsius, fahrenheit)",
        "type": "string"
      }
    },
    "required": ["location"]
  }
}]
```

Only `location` is listed in `required`, so `unit` is optional.